**We register the CA and copy the token in the Claude Console, so surely Anthropic also tells cloudflared where to forward. Is `--url` just a fallback?**

It's required. In the manual (no programmatic access) Docker Compose install of MCP tunnels on Claude Platform, currently in research preview, no ingress rules are pushed to cloudflared. The flag is its only forwarding target. Drop it and cloudflared has no route for incoming traffic, so every request comes back as a 503.

Keep the command as:

```yaml
command: tunnel --no-autoupdate run --url http://localhost:8080
```

That address points at the `mcp-proxy` container, which listens on `:8080` and shares its network namespace with cloudflared through `network_mode: "service:mcp-proxy"`.